**Rereading last month's recipe experiments**

A bakery-supply shop runs a Claude agent that scales and tests recipe formulas. Its developer wonders whether the conversation from a run several weeks ago was discarded when the agent finished, or whether it still exists.

With Claude Managed Agents (beta, header `managed-agents-2026-04-01`), it still exists. Each run takes place in a session, and sessions are stateful resources: their transcripts persist until you delete them. A session going idle does not remove its transcript, so if the developer wants old experiments gone, she has to delete them herself.

Claude Managed Agents is also not eligible for zero data retention (ZDR). There is one exception: self-hosted Managed Agents under Legacy ZDR. Outside that case, the shop should treat its agent runs as falling outside ZDR.